**My Claude Code plugin `my-plugin` has an agent file with `name: security-reviewer`. What do users type to call it?**

They type `@agent-my-plugin:security-reviewer`. A subagent, the separate assistant that a Markdown file under the plugin's `agents/` folder defines, gets the plugin's name as a prefix. With `name: security-reviewer` in the frontmatter and a plugin called `my-plugin`, its full name in Claude Code is `my-plugin:security-reviewer`, and putting `@agent-` before that full name is how a user invokes it:

```text
@agent-my-plugin:security-reviewer
```

When you write usage notes for your plugin, give people this whole prefixed form rather than only the short name from the frontmatter.